**Why previously stored data ties a platform to its former bucket and key**

Anthropic continues to need the earlier bucket and the earlier encryption key for data that was stored before a swap. A company serving Claude to end customers from a Google Cloud project therefore cannot shut the old one down as soon as the new one is saved; it leaves the old one functional until expiry. This retention rule belongs to Enterprise Frontier Safeguards (EFS), the beta feature on Claude Models on Google Cloud (Google managed), and it covers key replacements and bucket replacements alike.